A graduate student preparing a literature briefing wants to know what shape a generated summary will take before she relies on it, so she can plan which parts to copy into her own document. The `/summarize` slash command of the research-agent demo in Anthropic's repository anthropics/claude-agent-sdk-demos spells out that structure. It reads the notes in `files/research_notes/` and requires six parts, numbered in this order:

1. Executive Overview
2. Key Insights
3. Detailed Findings by Topic
4. Contradictions and Uncertainties
5. Knowledge Gaps
6. Source Quality Assessment

The first three parts report what the research found, moving from one paragraph to ranked bullet points to note-by-note detail. The last three record where sources disagreed, which questions remain open and how reliable the sources were.